**I blocked `169.254.169.254` on the box running my Claude browser agent. Done?**

That address, the cloud metadata endpoint, is one item on a longer list. For a deployment of the browser toolset (Anthropic Python and TypeScript SDKs, beta), the container's egress policy, meaning the outbound rules its network enforces, should do three things:

- Block the link-local and private address ranges in both IPv4 and IPv6. The metadata address falls under this rule.
- Permit outbound connections only to the hosts the task needs.
- Permit DNS only to the container's resolver.

When your rules match IP addresses, resolve the hostnames you allow at container start. Rules enforced outside the container don't see loopback inside it.